# Runbook review: recovering a Claude Desktop SSH session after a lost connection

A teammate proposed this runbook for SSH sessions, in which Claude Desktop drives Claude Code on a remote machine:

```text
When Desktop shows "Lost connection to Claude Code on <host>":
1. Select "Continue here anyway".
2. If that doesn't help, log in to <host> and run: claude --resume
3. If a card says "<host> doesn’t have this conversation", select "Start fresh".
```

**Step 1: change requested.** This card means that Desktop can't determine whether the remote work is still under way. **Continue here anyway** can lead Claude Code to do that work again. For a job that must not run twice, such as a data migration, add an earlier step: check on the remote machine whether it has already finished.

**Step 2: remove.** After this card, the conversation's Claude Code process may still be running, so `claude --resume` shouldn't be run for it on the remote machine. A resumed process alongside a live one means that both write to the same conversation. If the runbook covers terminal use more generally, it should say that someone unsure about the process adds `--fork-session`, which carries on in a copy of the conversation. Include the limit too: the two processes still share the same files.

**Step 3: change requested.** That card appears when Claude Code finds no saved history for the conversation. The default location is `~/.claude/projects/` on the remote machine. If the folder is missing for the SSH user, restore it, for example by mounting the home directory, and select **Try again**. **Start fresh** should come last and carry a warning, because after it the session has no way back to the earlier conversation.